A front-end developer publishes his linting plugin as an npm package and lists it in his agency's Claude Code catalog. Out of habit from local folder references, he wrote a package value that climbs up a directory with two dots, hoping to point at a working copy. The check now rejects the entry.

The catalog is a Claude Code plugin marketplace, and its file is `.claude-plugin/marketplace.json`. For an entry with an `npm` plugin source, a `package` value containing `..` makes the object match no source type, so `claude plugin validate` reports the error `Invalid input` on that entry's `source`. Removing the `..` from `package` clears this cause. Switching to a relative-path source won't let him reach outside the catalog either: a relative `source` that escapes the marketplace root, the directory containing `.claude-plugin/`, fails with `Path contains "..": <path>`.